`SRE_COMMANDER_MODEL` and `SRE_INVESTIGATOR_MODEL` are settings in the `.env` file of Anthropic's "Ship Your First Managed Agent" workshop. Every agent in the workshop runs on `claude-opus-5-5`, but each agent has its own model, so these two variables change the incident commander and the investigators separately. According to the workshop README, `claude-haiku-5-5` investigators are faster and cheaper, which helps when a room shares the rate limit of one API key.